**Q: I'm listing vault credentials with the Anthropic Terraform provider. For the ones that use a static bearer token, what do I actually get back about the auth setup?**

You get one field. In the `anthropic_beta_vault_credentials` data source of the Anthropic Terraform provider (public beta), each listed credential has an `auth` object, and its `static_bearer` variant is documented as the nested schema `items.auth.static_bearer`. That schema has a single read-only attribute, `mcp_server_url`, which is the URL of the MCP server that the credential authenticates against. Its type is String, and it is marked Sensitive. The `mcp_oauth` variant carries an attribute with the same name and description, alongside `expires_at` and `refresh`, but `static_bearer` lists the server URL alone.